**Q: Code review question: on the Claude API, our store-creation call uses `agent-memory-2026-07-22`, but the call that attaches the store to a Managed Agents session uses `managed-agents-2026-04-01`. Bug?**

That code is correct. In Claude Managed Agents, the beta header follows the endpoint being called. Creating a memory store, the beta resource that holds an agent's cross-session memory, hits a memory store endpoint, which takes `agent-memory-2026-07-22`. Attaching that store happens on a session endpoint, and session endpoints take `managed-agents-2026-04-01`.

Don't try to unify them by sending both: a memory store request carrying the two headers returns a `400`. The split disappears only on Amazon Bedrock, where memory store requests use `managed-agents-2026-04-01` as well and `agent-memory-2026-07-22` shouldn't be sent.